**Checking support before building on annotation helpers**

Before a new feature in a Zoom React Native Video SDK app adopts the annotation helper APIs, the developer should confirm that those APIs are currently supported, and should regard them as sensitive to version. The reason is that deprecation signals show up on the annotation helper type and class pages of the crawled reference. This finding is the entry "Deprecated annotation helper surface in reference" on the "Deprecated and Contradictions" page of the partner-built Zoom plugin, hosted in anthropics/knowledge-work-plugins.